A build engineer generates her company's Claude Code plugin catalog with a script that reads values from a spreadsheet export. One plugin name arrived with a trailing newline, and the owner cell was blank. Neither flaw stands out when she skims the result.

`claude plugin validate <path>` catches both in `marketplace.json`, the file that lists a marketplace's name, owner and plugins. A control character, such as an escape or a newline, or a Unicode bidirectional-formatting character is an Error in either kind of name:

- `Marketplace name cannot contain control or bidirectional-formatting characters` refers to the top-level `name`.
- `Plugin name cannot contain control or bidirectional-formatting characters` refers to `plugins[i].name`.

The blank cell leaves `owner.name` empty, which gives the Error `Author name cannot be empty`. The wording says author, but the field to fill is `owner.name`. She strips the stray characters in her script and supplies an owner.